Sofia administers developer tooling at a mapping company. She wrote a careful set of Claude Code permission rules for the organization, then found that teams keep adding their own rules in repository settings, in personal files, and on the command line with `--allowedTools`.

Claude Code managed settings, which an organization deploys to every developer's machine, have a key for this case. Setting `allowManagedPermissionRulesOnly` to `true` limits which permission rules from user, project, and local files and from `--allowedTools` apply.

Placement matters. The key goes at the top level of `managed-settings.json`, next to the `permissions` object and not inside it:

```json
{
  "permissions": {
    "deny": [
      "Read(./.env)"
    ]
  },
  "allowManagedPermissionRulesOnly": true
}
```

Sofia keeps her organization's rules under `permissions` and adds the boolean as a sibling key.